A clinic coordinator at a law school is writing a one-page handout for incoming students. She wants to show them exactly what to type when they need a first version of a document for a client.

In the legal-clinic plugin from Anthropic's claude-for-legal repository, the draft skill takes the document type as its argument. A student who needs a tenant's answer in an eviction case types:

```
/legal-clinic:draft eviction-answer
```

A student preparing an asylum client's declaration types:

```
/legal-clinic:draft asylum-declaration
```

The skill's argument hint also gives 'demand-letter' as an example document type. The argument matters because the skill tells Claude to match the requested type to one of the clinic's templates. The handout should add that each result is a starting point that needs student analysis and attorney review.